When Claude asks through the Claude API to read or change a file, the file operation happens only once the developer's application carries it out. The request shows up as a `tool_use` block, which is the part of a response that holds a tool command, and the application executes it locally and returns the outcome. This division of labor is why the text editor tool is called client-side.